**Q: Is the Solara platform the only thing Claude powers at Panorama?**

No. Solara, Panorama's purpose-built generative AI tool for student data, is one of four items in Anthropic's case study on the K-12 education company. Claude powers three other capabilities on Panorama's educational platform. Dynamic data summaries generate personalized insights from multiple educational data sources. Pattern recognition identifies trends and connections across datasets to develop targeted interventions. Strategic recommendations give AI-driven guidance to educators who are developing personalized support plans.